**Design note: the MCP server in our Claude plugin**

*Context.* Our finance product is getting a Claude plugin named `expense-reports`, a folder that people add as one unit. Customers use claude.ai chat, Cowork, and Claude Code, and some are on Team or Enterprise plans.

*Decision 1: ship a skill with the server.* An MCP server gives Claude the product's tools. With the connector alone, Claude has to work out our workflow from tool names. The plugin therefore includes a skill that says when and how to use those tools, and that holds the sequence, the defaults, and what good output looks like.

*Decision 2: use a remote server.* We considered a local MCP server, which the app starts as a command. Claude Code loads one, and so do Cowork sessions that run on the person's computer, but chat ignores it. Chat is the narrowest app we care about, so the plugin references a remote server by URL in `.mcp.json` at the plugin root:

```json
{
  "mcpServers": {
    "expenses": {
      "type": "http",
      "url": "https://mcp.example.com/mcp"
    }
  }
}
```

*Decision 3: keep credentials out of the folder.* Anyone who installs a plugin receives its files, so `.mcp.json` carries no API keys or other secrets. On claude.ai and in Cowork, users sign in through the server's OAuth flow.

*Consequence for onboarding.* On Team and Enterprise plans, an Owner adds the connector for the organization, and members afterward connect with their own accounts. Our setup guide needs instructions for both roles.